The Zoom plugin's "Virtual Method Implementation Guide" for the Windows Meeting SDK sets out four critical rules. First, implement all pure virtual methods (those declared with `= 0`), with no exceptions. Second, include the WIN32-conditional methods, which are required even though they sit inside `#if defined(WIN32)` blocks. Third, pay attention to the SDK version, because different versions have different required methods. Fourth, use exact signatures: parameter names can differ, but types and order must match exactly.